**What users see when a backdrop shader doesn't run**

GPU animation behind the conversation isn't guaranteed in the Desktop app's Code tab. Reduced motion blocks every shader, and the app can stop one that flashes or runs too slowly. In those cases a Claude Code mod's backdrop falls back to its still layer with no shader output on top, so that layer should look complete without help. The still layer is the single `Svg` passed as a child to the `Shader` element, which requires Claude Code v2.1.326 or later.